**Briefing: the Monk plugin in the Claude marketplace**

Monk appears in the Claude plugin marketplace at claude.com/marketplace/plugins/monk, where it is described as an "MCP Server for interacting with Monk Finance Platform." The page carries an "Add to Claude" link, so the server can be added to Claude from there.

*What it is for.* According to its listing, the Monk MCP server lets AI assistants connect directly to a user's Monk instance. Once connected, the assistant can get work done through natural language. The examples given are checking balances and verifying collections, followed by "and more."

*How access is governed.* The listing says the server offers tools for querying and interacting with the user's data, and that configurability and permissions are enforced by security roles. It also states that the server maintains control through three kinds of features: authentication, authorization and risk mitigation.

*What it exposes.* Ten tools are named on the marketplace page, in this order:

1. `get_customer`
2. `get_invoice`
3. `get_invoice_conversation`
4. `list_ar_conversations`
5. `list_customer_balances`
6. `list_customers`
7. `list_invoices`
8. `list_organizations`
9. `get_customer_by_stripe_id`
10. `get_customer_activity`

Half of these names begin with `get_` and half begin with `list_`. Between them they refer to customers, customer balances, customer activity, invoices, conversations and organizations in the connected Monk instance.